**Q: Our models run on Google Cloud's Agent Platform, but our staff don't sign in with Google accounts. What do I pick in the Enterprise Admin Console for Claude Desktop?**

Choose **Workforce Identity** in the **Credential kind** field on the **Connection** page. That is the recommended kind for Agent Platform with another identity provider, and it takes two fields: **Workforce Identity audience** and **Workforce Identity IdP (OIDC)**.

For organizations whose users do have Google accounts, the recommendation is **Interactive sign-in**, with a **Google OAuth client ID** and **Google OAuth client secret**. Both values come from your own Desktop-app OAuth client. That client secret is the exception to the console's refusal to save secrets that it recognizes.